**First step before storing MCP credentials from Java**

Credentials for MCP servers need a container in Claude Managed Agents, and that container, called a vault, has to exist before anything is added to it. Its identifier looks like `vlt_01ABC...` and is read from the returned object with `id()`. In the Anthropic Java SDK, the beta call that produces the vault is `client.beta().vaults().create`, given a `VaultCreateParams` object:

```java
var params = VaultCreateParams.builder()
    .displayName("Alice")
    .build();
var vault = client.beta().vaults().create(params);
```